**Something looks odd in my Terraform output. One of our Anthropic telemetry destinations is in `metadata_only` mode, yet it still shows a number for `max_content_bytes`. Shouldn't that have been cleared?**

No, a number there is expected. In the Anthropic Terraform provider's `anthropic_telemetry_destinations` data source, a destination whose `traces.content_mode` is `metadata_only` keeps its `traces.max_content_bytes` value. The `content_mode` attribute says what the exported spans contain and is either "metadata_only" or "content". The `max_content_bytes` attribute is the most bytes of content that one exported span can contain. That stored limit applies once `content_mode` is `content`, at which point the API shortens longer content to that size before it delivers the span.